**Q: I gave Claude a tool through the Claude API and it came back asking to call it, but nothing ran. Doesn't Claude run the function for me?**

No. When you define a custom tool, such as a function that returns the current date and time, Claude only requests the call by responding with a tool use block. Running the function is your application's job. Your code reads the arguments from that block, executes the function, and sends the output back to Claude in a follow-up request.

Once Claude has the results, it responds with a final message that works them into a natural answer for the user. That round trip completes the tool use workflow, and it is how Claude gets information like the real current time through your function.